# Four customers, four outcomes: eligibility and retention on Amazon Bedrock

The short scenarios below show how account status changes what a customer gets from Claude Opus 5.6 and the Claude Mythos models on Amazon Bedrock.

**Customer A turned data retention on for Claude Fable and has no zero data retention confirmation.** When it starts calling Claude Opus 5.6, those prompts and responses are retained too. The setting reaches across the AWS account in every region where it was set, although a project can have its own.

**Customer B is eligible for Enterprise Frontier Safeguards on Amazon Bedrock and has no Amazon S3 bucket connected.** The missing bucket is no obstacle, and its own use of Claude Opus 5.6 can qualify for zero data retention. It should get confirmation from AWS that zero data retention is on before depending on it. Had a bucket been connected already, the customer would ask AWS whether that bucket receives this model's data.

**Customer C works in AWS GovCloud (US).** There, Claude Opus 5.6 is offered with zero data retention only, to customers eligible for Enterprise Frontier Safeguards. Eligibility is what counts, and the customer doesn't set the safeguards up to gain access. It asks its AWS account team whether the account can use the model in GovCloud (US).

**Customer D is verified through the Cyber Verification Program.** Verification through one of Anthropic's programs is the condition for using the limited-availability Mythos models: Claude Mythos 5.2 (`anthropic.claude-mythos-5-2`, with routing prefixes `global`, `us` and `eu`) and Claude Mythos 5.1 (`anthropic.claude-mythos-5-1`, with `global` and `us`). It shouldn't assume that Customer B's terms apply to it, because the Cyber Verification Program has its own requirements.